Archiving a session in self-hosted Claude Managed Agents has a precondition and a side effect. The precondition concerns status: while the session is `running`, the server can refuse the request, so wait for the session to leave that state. The side effect is that the session's volume is removed. Copy whatever you need from `/workspace` before you archive.